The developer of a meal-kit subscription service wants an agent to look up orders, so they paste the order service's key into a file that the agent's scripts can read. It works, but it exposes the key.

In Claude Managed Agents (beta), code that runs in the sandbox, where `bash` and the file tools execute, can use a credential. If the agent is tricked into running a script, that script could send the key to an outside host, or use it to read the orders of every customer.

Three controls apply: credentials in vaults, limited networking, and approvals for risky actions. A vault keeps the secret outside the sandbox, and for an environment variable credential the code sees only a placeholder. Limited networking restricts which hosts sandbox code can reach. The key's own permissions still need narrowing at the order service that issued it.